`response.diagnostics.cache_miss_reason.type` passes through two attributes that can each be `None` in the Anthropic Python SDK. `response.diagnostics` is `None` on a first turn, without opt-in, or when nothing diverged before the last breakpoint. `cache_miss_reason` is `None` while the Claude API cache diagnostics comparison is still pending. Test both before reading the type:

```python
if (
    response.diagnostics is not None
    and response.diagnostics.cache_miss_reason is not None
):
    print(response.diagnostics.cache_miss_reason.type)
```